**Q: Why do Claude tool-use agents need a loop at all? I thought it was request, tool call, result, done.**

That sequence covers only the case where Claude calls a tool exactly once. Real tasks often take several calls. A calendar agent built with the Anthropic Python SDK and `claude-opus-5-6` might create an event, read the confirmation, and then create another. Each time Claude wants a tool, the Messages API response carries `stop_reason` set to `"tool_use"`.

The structure that handles this is called the agentic loop. It is a `while` loop with the condition `response.stop_reason == "tool_use"`. Inside it, your code runs the requested tool, feeds the result back in a `tool_result` block, and requests the next response. The loop ends once `stop_reason` holds any other value.